**Reviewing a teammate's script that prunes plugins with the Claude Enterprise Plugins API. It treats `created_by: null` as "probably ours." Approve?**

Reject it. The inventory includes plugins that members and administrators add in claude.ai, and a delete permanently removes the plugin plus any versions other people contributed.

A script may treat a plugin as the pipeline's own only when `created_by` is an `api_actor` whose `api_key_id` is one of the pipeline's keys:

```json
{ "type": "api_actor", "api_key_id": "apikey_01Nq9vN6rT2zH7uW4bX5mR8s" }
```

Any other value, `null` included, rules out an automatic delete. The same test applies to each version's `created_by`, across every page of `GET /v1/organizations/plugins/{plugin_id}/versions`. If one version fails the test, the script should leave the plugin in place.